To reserve rental tents for an event three months away, a caterer pays the supplier half the price up front. She wants to know whether that payment counts as this month's expense. The ap-processor skill in Anthropic's small-business plugin says it does not. Its coding rules put a deposit or prepayment to a vendor among the categories that routinely go wrong and tell Claude to code it as prepaid or vendor deposit. The rules give the reason in one sentence: "Expensing a deposit understates the month and double-counts on delivery." Her payment is therefore held as a prepaid amount or vendor deposit, which avoids counting the same money once now and again when the tents arrive.